**Q: I ran Step 3 of Anthropic's clinical-trial-protocol skill, and Step 4 hasn't run yet. There's no `02_protocol_draft.md`. I'm guessing that's normal at this point?**

That is expected. Step 3 of the clinical-trial-protocol skill in Anthropic's anthropics/healthcare repository lists two files as not updated yet. `waypoints/02_protocol_draft.md` will be created by Step 4's concatenation, so Step 3 does not produce it. `waypoints/intervention_metadata.json` is also left alone and will be updated after Step 4 completes. What Step 3 does touch is limited to two files: it creates `waypoints/03_protocol_intervention.md` with protocol Sections 6-7, and it updates `waypoints/02_protocol_metadata.json` to mark step 3 complete.